**I'm reviewing a teammate's pull request and see `system_:` in a Claude API call written in Ruby. Typo, or on purpose?**

It's on purpose, so leave it alone. The Anthropic Ruby SDK names the system prompt parameter of `client.messages.create` `system_:`, and the trailing underscore keeps it from shadowing Ruby's `Kernel#system`. The value is an array of text blocks. Your teammate doesn't have to build SDK objects for those blocks either, because plain hashes are accepted through the SDK's `OrHash` type alias:

```ruby
message = client.messages.create(
  model: :"claude-opus-5-6",
  max_tokens: 16000,
  system_: [{ type: "text", text: "You review pull requests." }],
  messages: [{ role: "user", content: "Summarize the key points" }]
)
```